The `matter-workspace` skill in the commercial-legal plugin of Anthropic's claude-for-legal repository specifies what follows a new matter's intake interview. Claude is told to write `matters/<slug>/matter.md` from a template, seed `history.md` with a single "Opened" entry and create an empty `notes.md`. The skill says not to auto-switch to the new matter. Claude is instead to ask: "Want to switch to `<slug>` now? (`/commercial-legal:matter-workspace switch <slug>`)"